**Our LLM gateway only speaks bearer tokens and can't sign AWS requests. Must I create a permanent key in the AWS Console to reach Claude Platform on AWS?**

No. Claude Platform on AWS, the Anthropic-operated Claude API that you access through an AWS account, accepts short-term API keys. A short-term key is a time-limited token generated from your AWS credentials, and it replaces the long-lived key that you would otherwise provision in the AWS Console. It is meant for workloads that hand a credential to a separate process. Your gateway is one such case. Others are a serverless function, or any tool that supports bearer-token authentication but lacks AWS Signature Version 4 (SigV4) request signing. Generate the token where the AWS credentials live, then give it to the gateway.